**Q: We never set an hourly downtime cost. So if I ask the Claude for Manufacturing breakdown skill to price a stoppage, it won't plug in an industry average, correct?**

Correct. The breakdown-diagnosis skill in Anthropic's Claude for Manufacturing plugin says never to reach for an industry figure. Asked what downtime cost, it resolves the cost per hour in this order: `MFG_DOWNTIME_COST_PER_HOUR` if set, then a confirmed rate in the plant profile, then a placeholder in that profile, labelled as one. It multiplies hours by the rate and shows the result as an internal figure with its source.

If neither route holds a rate, the skill reports minutes and hours, names the rate and both ways to set it, and stops.